**Q: What are the exact steps for the version check a dual-version MCP client does over STDIO, and which errors mean "go legacy"?**

SEP-2575, "Make MCP Stateless" (a Model Context Protocol proposal created 2025-06-18, status Final), lays out the probe for a client supporting both a new stateless version and a legacy version that requires `initialize`:

1. Send `server/discover` with the MCP Protocol Version `_meta` field set to your preferred new version.
2. If the server supports it, or any new-style version your client also supports, use the discovered version for subsequent requests.
3. If the server returns `Unsupported protocol version` or `Method not found`, fall back to your supported legacy version and perform the `initialize` handshake.

Either of those two errors triggers the fallback.